**Got an API key for Claude Platform on AWS. Where do I put it?**

Either set the `ANTHROPIC_AWS_API_KEY` environment variable or pass the key when you create the SDK client. The option is `api_key` in Python, `apiKey` in TypeScript and PHP, `APIKey` in Go, `.apiKey()` in Java, `AwsClientOptions.ApiKey` in C#, and `Auth::ApiKey` in Rust.

A Python example with the `AnthropicAWS` client:

```python
from anthropic import AnthropicAWS

client = AnthropicAWS(api_key="YOUR_KEY", aws_region="us-west-2")
```

API key authentication replaces SigV4 request signing for simpler paths such as local development and scripts. The key must be a Claude Platform on AWS key. First-party keys from the standard Claude Console don't work with this endpoint.